A client reading a streamed text reply from the Claude Messages API sees the message open, a block open, text arrive, the block close, a message-level update, and the message end. In sequence, the names are `message_start`, `content_block_start`, `content_block_delta`, `content_block_stop`, `message_delta` and `message_stop`. The name shows up twice per event, once on the `event:` line and again as `type` in the JSON on the `data:` line:

```
event: message_stop
data: {"type":"message_stop"}
```

This wire format is Server-Sent Events.